Bringing a PHP project's Claude API client up to a release that understands named parameters takes one Composer command. The target is v0.5.0 or later of Anthropic's PHP SDK, because v0.4.0 and the versions before it took all request options in one `$params` array and reject a streaming call that names its arguments, with the error `Unknown named parameter $model`. The command to run is `composer require "anthropic-ai/sdk"`, where `anthropic-ai/sdk` is the package under which the SDK is installed.